**How to add the text editor tool to a Python request on the Claude API**

This how-to uses the Anthropic Python SDK to give Claude Opus 5.6 (`claude-opus-5-6`) the text editor tool, an Anthropic-defined tool for viewing and modifying text files.

1. Use the Messages API. The text editor tool is offered at `/v1/messages`, and every model supports it there.
2. Declare the tool with type `text_editor_20250728` and name `str_replace_based_edit_tool`. This version came out on July 28, 2025. Compared with `text_editor_20250429`, it fixes some issues and introduces the optional `max_characters` parameter, and nothing else differs.
3. Set `max_characters` if you want to control truncation when large files are viewed. The parameter works only with `text_editor_20250728` and later versions.

```python
client = anthropic.Anthropic()

response = client.messages.create(
    model="claude-opus-5-6",
    max_tokens=1024,
    tools=[
        {
            "type": "text_editor_20250728",
            "name": "str_replace_based_edit_tool",
            "max_characters": 10000,
        }
    ],
    messages=[
        {
            "role": "user",
            "content": "There's a syntax error in my primes.py file. Can you help me fix it?",
        }
    ],
)

print(response)
```

4. Budget for the tool. Claude Opus 5.6 belongs to the Claude 4.7 and later group, so this request carries 974 input tokens beyond its base tokens. The same count applies to Claude Mythos Preview. On a Claude 4.6 or earlier model, the same tool version would add 745.
5. Handle the commands yourself. The text editor is a client-side tool that runs in your environment, so your application performs the file operations and returns each outcome in a `tool_result`.